An event organizer's speaker-scouting tool trims its conversation history by keeping only the newest unfinished reply from Claude. Short web searches succeed, but longer ones that pause several times end in a 400 error.

Those unfinished replies are Claude API responses with `stop_reason: "pause_turn"`, returned when the server-side sampling loop behind tools like web search reaches its iteration limit. They depend on one another. A later response can open with the result of a tool call that was made in an earlier paused response, and the API returns a 400 if that tool call is missing from `messages`.

The trimming step therefore has to leave these replies alone. Keep every paused response, each appended unchanged as its own new assistant message:

```python
messages.append({"role": "assistant", "content": response.content})
```

This Python line runs once per pause, before the request is sent again.